Finding the helper header for a feature of the Zoom Video SDK for Windows is mostly a matter of one naming pattern. The names user, audio, video, share, chat, recording, livestream, livetranscription, phone and video_source each fill the slot in `zoom_video_sdk_<name>_helper_interface.h`. Two files break the pattern: `zoom_video_sdk_cmd_channel_interface.h` for the command channel and `zoom_video_sdk_audio_send_rawdata_interface.h` for sending raw audio. The API reference in the partner-built Zoom plugin includes all of them from the same folder, `helpers/`.

```cpp
#include "helpers/zoom_video_sdk_phone_helper_interface.h"
#include "helpers/zoom_video_sdk_cmd_channel_interface.h"
#include "helpers/zoom_video_sdk_audio_send_rawdata_interface.h"
```